After debugging authentication in Claude Code, a developer who turns to implementing a new API endpoint is carrying details that no longer matter and that distract from the new work. Anthropic's November 25, 2025 guide on CLAUDE.md files advises resetting the context window at such switches between distinct tasks. The reset drops accumulated history but keeps the CLAUDE.md project configuration in place. The command that does it is:

```
/clear
```